**IP Portfolio Tracker and IP Renewal Watcher**

The IP Portfolio Tracker is an agent in the `ip-legal` plugin of Anthropic's Claude for Legal repository. It covers registrations, renewals, maintenance fees and use declarations, and it is run by command:

```
/ip-legal:portfolio
```

The IP Renewal Watcher, in the same intellectual property plugin, is a scheduled agent instead. It produces a deadline report from the IP portfolio register.